# Code review: an undo feature in the TypeScript Claude Agent SDK

This pull request adds file checkpointing, the feature that restores files an agent edited, using `query` from `@anthropic-ai/claude-agent-sdk`.

```typescript
const opts = { enableFileCheckpointing: true };
const response = query({ prompt: "Refactor the authentication module", options: opts });

let checkpointId: string | undefined;
let sessionId: string | undefined;

for await (const message of response) {
  if (message.type === "user" && message.uuid && !checkpointId) checkpointId = message.uuid;
  if ("session_id" in message && !sessionId) sessionId = message.session_id;
}

if (checkpointId && sessionId) {
  const rewindQuery = query({ prompt: "", options: { resume: sessionId } });
  await rewindQuery.rewindFiles(checkpointId);
}
```

**Comment 1.** The test `message.type === "user" && message.uuid` is right, but `opts` lacks `extraArgs: { "replay-user-messages": null }`. That argument is required to get user message UUIDs, which are the checkpoints, into the stream.

**Comment 2.** Wrap the first loop in try/catch. A single-shot `query()` yields an error result and then throws. In that case the loop has already stored both IDs, so catching the error lets the rewind still run. Connection or process failures produce no result message, so keep the `checkpointId && sessionId` guard.

**Comment 3.** The empty prompt is correct, since it opens the connection. The resumed options drop checkpointing, though, and it has to be enabled there as well. Spread `opts` in.

**Comment 4.** Call the rewind from inside the response loop.

The rewind block should read:

```typescript
const rewindQuery = query({
  prompt: "",
  options: { ...opts, resume: sessionId }
});

for await (const msg of rewindQuery) {
  await rewindQuery.rewindFiles(checkpointId);
  break;
}
```